Environment-based credentials are the default in the Claude API Go SDK, but they leave the choice of key to whatever the environment supplies. Code that must inject one exact API key needs an explicit override at the moment the client is constructed. That requirement is the only reason to use the explicit form, and a key should still not be hardcoded. The override is the client option `option.WithAPIKey`, shown here with a placeholder value:

```go
client := anthropic.NewClient(option.WithAPIKey("your-api-key"))
```